Six months of Claude Max 20x at no cost is what Anthropic gives open-source contributors in thanks for their hard work, on the view that these contributors keep the ecosystem running. A contributor who wants the free subscription has to apply for it. The offer goes by the name Claude for Open Source Program.